# Troubleshooting: a Managed Agents session hangs after a reconnect

**Symptom.** A client is following a Claude Managed Agents session through `GET /v1/sessions/{id}/events/stream`, the server-sent events (SSE) stream that is the main channel for real-time agent output. The connection drops, the client reopens it, and nothing further happens. Sending a `user.message` to nudge the session returns a 400.

**Cause.** The stream does not replay events. If it dropped while a tool call was pending resolution by the client, the sequence runs like this: the client disconnects, the session idles, the client reconnects, and the resolution is never sent. The session is deadlocked. Three event types can be pending in this way: `agent.tool_use`, `agent.mcp_tool_use` and `agent.custom_tool_use`.

**Why the nudge failed.** A session with `stop_reason: requires_action` is waiting on you and takes only settle events. In that state a `user.message` gets a 400, unless the session has async tools.

**Fix.** Run this sequence on every connection, including the first:

1. Open `GET /v1/sessions/{id}/events/stream`.
2. Fetch the event list from `GET /v1/sessions/{id}/events`.
3. Dedupe the two sets by event ID.
4. Proceed, answering any call that is still pending.

| Pending call | Event that resolves it |
|---|---|
| A call whose `evaluated_permission` is `ask` | `user.tool_confirmation` |
| A custom tool's call | `user.custom_tool_result` |

**A similar stall with another cause.** A session paused at its budget reports `budget_reached` and likewise accepts settle events only. To resume it, change the budget or remove it.